**Q: We append `{"role": "system", "content": "..."}` entries to `messages[]` on Claude Sonnet 5.5. A teammate wants to point the same code at Claude Sonnet 5. Same family, so it should carry over, right?**

It won't carry over. Those entries are mid-conversation system messages, operator instructions added to the Claude API's `messages[]` array after a conversation is underway, and Claude Sonnet 5 doesn't offer them. Claude Sonnet 5.5 and Claude Sonnet 5.6 both do, so the family name tells you nothing here; the exact version decides.

For Claude Sonnet 5, use the top-level `system` parameter instead. If you use prompt caching, remember that `system` renders before `messages`, so editing it mid-conversation causes the cached turns to be processed again uncached.